It is late, and Samir, the on-call engineer for a recipe app, has only a terminal. A teammate disabled a Claude API key earlier, and he needs one command that switches it back on. He starts composing a JSON payload and stalls on what to put in it.

No payload is needed. The Enable API Key endpoint in the Claude API's beta organization API is called with a bodyless POST request:

```bash
curl https://api.anthropic.com/v1/organizations/api_keys/$API_KEY_ID/enable \
    -X POST \
    -H 'Content-Length: 0' \
    -H 'anthropic-version: 2026-10-21' \
    -H "Authorization: Bearer $ANTHROPIC_API_KEY"
```

`$API_KEY_ID` holds the ID of the disabled key, and `$ANTHROPIC_API_KEY` is the credential sent as the bearer token. On success the key's `status` becomes `active`. The command won't bring back an archived or expired key, and a disabled Admin API key can be turned on only in the Console.